`Anthropic::BetaRefusalFallbackMiddleware` is the alternative to the server-side `fallbacks` parameter in the Anthropic Ruby SDK, and the provider determines which of the two applies. Both are beta ways to move a refused request to another model. With server-side support, a Claude Fable 5.2 request carries `fallbacks` and the beta header `server-side-fallback-2026-07-01`. Without it, `fallbacks` is left out and the middleware makes the SDK do the retry.

```ruby
# For a provider with no server-side support
client = Anthropic::Client.new(
  middleware: [Anthropic::BetaRefusalFallbackMiddleware.new([{model: provider_model_id}])]
)
state = Anthropic::BetaFallbackState.new # one per conversation
```

Each `client.beta.messages` call then takes `request_options: {fallback_state: state}`.